A food bank's volunteer developer has run the same self-test three times. It finds nothing wrong, yet one newly started pod still doesn't link Claude to the donation-inventory server, and Kubernetes lists it as `Running` without being Ready.

The self-test is `doctor`, the diagnostic of the tunnel client in a Claude Enterprise MCP tunnel, and it passes in two situations where trouble remains. One is a tunnel at capacity. The other is an `exceeds limit 100` message in the log.

A tunnel client refused at the limit waits and repeats `relay authenticated`. The line to look for is `relay reports this tunnel at capacity`, which appears only in about the first minute of the wait, so the log must be read without `--since`.

For a new Helm pod that is `Running` and not Ready, both causes need checking: the tunnel client's connection and the tunnel's capacity.